A sandbox in a Kubernetes deployment of self-hosted Claude Managed Agents may have no pod to `exec` into when you need its `/workspace` files. Install `jq`, set `$SANDBOX` to the sandbox's name, and reach the persistent volume claim `workspace-$SANDBOX` through a short-lived, read-only mount. The script waits up to five minutes for readiness, writes `$SANDBOX.tar`, and removes its helper pod, `copy-workspace-$SANDBOX`.

```bash
kubectl -n cma get sandbox "$SANDBOX" -o json | jq --arg volume "workspace-$SANDBOX" '{
  apiVersion: "v1", kind: "Pod", metadata: {name: ("copy-" + $volume)},
  spec: (.spec.podTemplate.spec | {
    runtimeClassName, nodeSelector, tolerations, imagePullSecrets, securityContext,
    automountServiceAccountToken: false, restartPolicy: "Never", terminationGracePeriodSeconds: 1,
    containers: [.containers[] | select(.name == "worker") | {
      name: "copy", image, resources, securityContext, command: ["sleep", "3600"],
      volumeMounts: [.volumeMounts[] | select(.mountPath == "/workspace") | .readOnly = true]}],
    volumes: [{name: "workspace", persistentVolumeClaim: {claimName: $volume, readOnly: true}}]})}' \
  | kubectl -n cma create -f - &&
  kubectl -n cma wait "pod/copy-workspace-$SANDBOX" --for=condition=Ready --timeout=5m &&
  kubectl -n cma exec "copy-workspace-$SANDBOX" -- tar -C /workspace -cf - . > "$SANDBOX.tar"
kubectl -n cma delete pod "copy-workspace-$SANDBOX"
```